A developer behind an online language-tutoring service has just obtained an admin token. He wants to register the company's Google Cloud bucket from the terminal with cURL, but he isn't sure where in the request the token goes.

He is using the Admin API to set up customer-owned storage for Enterprise Frontier Safeguards (EFS), a beta feature that holds a workspace's Sealed Safety Data in a bucket in your own cloud account. These requests authenticate with an access token that has the `org:admin` scope, and cURL sends it in the `authorization: Bearer` header. Anthropic's examples read the value from the `$ANTHROPIC_AUTH_TOKEN` environment variable:

```bash
export ANTHROPIC_AUTH_TOKEN="your-org-admin-access-token"
```

Each cURL command then carries this option:

```bash
-H "authorization: Bearer $ANTHROPIC_AUTH_TOKEN"
```

The token's account needs the admin role, and the requests also send `anthropic-version: 2026-10-21` and `anthropic-beta: efs-2026-10-01`.